A code execution outcome passed to the Claude Messages API in a user message can be an error, a plain result, or a result whose standard output is encrypted. These correspond to the types `code_execution_tool_result_error`, `code_execution_result` and `encrypted_code_execution_result`. Whichever one applies goes in the `content` field of a single wrapper block, next to a required `tool_use_id` string; `cache_control` may be added, omitted or set to null. The wrapper's `type` is `code_execution_tool_result`.

```json
{
  "type": "code_execution_tool_result",
  "tool_use_id": "TOOL_USE_ID",
  "content": {"type": "code_execution_tool_result_error", "error_code": "unavailable"}
}
```